# Listed provider or Custom: comparing the two paths in the Claude Console's OpenTelemetry form

The Claude API sends OpenTelemetry traces to a *destination*, which records your observability platform's OTLP endpoint and authentication. You create one by opening https://platform.claude.com/settings/opentelemetry, clicking **Add destination**, completing the fields, and clicking **Add destination** once more to save. The **Provider** field determines how the rest of the form looks.

| | Listed platform | **Custom** |
| --- | --- | --- |
| When to use it | Your platform is in the list | Your platform isn't listed |
| Connection fields | The platform's details, such as an API key | **OTLP endpoint URL**, **Request headers**, **Traces endpoint URL** |

## A field for the Custom path

**Traces endpoint URL** is optional and sits under **Advanced** in the **Traces** section. It suits a platform that receives traces somewhere other than the OTLP endpoint URL plus `/v1/traces`. Supply the full URL, such as `https://gateway.example.com/custom/traces`, on the same host as the OTLP endpoint URL, and the API sends there instead.

## A field that the provider prefills

When **Span content** is **Full content**, **Advanced** also offers **Maximum content size in MB**, the most content the API sends per span. The Console fills this optional value from your **Provider** selection. Edit it to suit your platform's capacity, or clear it to send as much as the API allows.

## Common to both paths

**Name** can stay blank. Anthropic delivers traces of your organization's Claude Platform activity to the third-party OTLP/HTTP endpoint that you specify. Delivered data resides outside Anthropic with your chosen service, subject to its retention and access controls.